Twenty minutes into an interior-design project, a client changes the brief: the sofa must now fit through a narrow stairwell. Earlier, the app's lead agent had sent a helper to shortlist sofas, and the developer assumes that a new helper must be briefed from zero, with the old shortlist pasted in.

In a Claude Managed Agents (beta) multiagent session, that rebriefing is unnecessary. The coordinator, the agent that delegates, gives work to subagents, and each subagent runs in a thread, a context-isolated event stream with its own conversation history. Threads are persistent. The coordinator can send a follow-up to the subagent it called earlier, and that subagent retains its prior turns, the sofa search included.

Since threads are context-isolated, the follow-up should state the new stairwell constraint: the helper remembers its own turns, not the coordinator's exchange with the client.